One member takes up the opposing case, and each disagreement among members arrives paired with whatever would resolve it. That is how the marketplace listing describes the handling of dissent in Genius Council, a plugin for Claude by Lex from SigmaStudioz in which a real decision goes before a council of ten named problem-solving habits.